**Q: Some tools in my MCP connector let the caller build the endpoint path and query string, and others always hit one endpoint. Do I need to cite API docs in all of them for Anthropic's directory?**

Only in the first kind. A custom query tool is one that accepts freeform endpoint paths, query strings, or request bodies that the caller constructs. Its description must link to the target API or name it explicitly.

This description passes:

```text
Queries the Slack Web API, see https://api.slack.com/methods
```

This one fails when it carries no further context:

```text
Makes a request to the API
```

Your purpose-built tools, which call a fixed endpoint internally, don't need an API docs reference for Anthropic's connector directory review.